Jun's team at a game studio already pushes Claude Desktop's settings to every workstation through device management. A vendor demands an app secret for login, and Jun would rather not write and maintain a separate script for both macOS and Windows just to supply one value.

He can skip the script. A Claude Desktop configuration delivered by MDM (device management) or by a bootstrap server can carry any identity provider's OAuth client secret inline. The secret goes in `oauth.clientSecret` of the server's `managedMcpServers` entry, the entry that defines a managed MCP server. This differs from the Enterprise Admin Console, which stores only a Google Desktop app client's secret. The authorization server is still required whenever a secret is set. If a configuration file sets both an inline secret and a client secret helper script, the script wins.